Lucía leads engineering at a small agency that has just signed a new client. She wants a separate area in the agency's Claude organization for that project, but she first needs to check that a teammate has not already made one.

What she wants is a workspace, and the Claude API's Organization endpoints list and create workspaces at the same path:

```
GET  /v1/organizations/workspaces
POST /v1/organizations/workspaces
```

List Workspaces is the `GET` request, and it lists the organization's workspaces. Create Workspace is the `POST` request, and it creates a new one. Neither path contains a workspace ID, unlike the endpoints for a single workspace, which add `{workspace_id}` to the path. Lucía sends the `GET` first, finds nothing for the client, and then sends the `POST`.